**Claude.ai subscription** is a button on the sign-in screen of the Claude Code extension for VS Code, shown in the chat panel. It signs you in with a Claude plan: Pro, Max, Ultra, Team, or Enterprise. After you click it, the rest of the sign-in takes place in your browser, where you finish the process.